**Q: Why spend time on a setup interview for ip-legal? I just want to use the commands.**

The cold-start-interview skill of the claude-for-legal ip-legal plugin gives Claude an explanation to offer when a user objects to the time cost. Every command in the plugin reads from the configuration that the interview writes, so a generic configuration gives generic output: a generic enforcement posture, approval chain and clearance threshold. The skill argues that supplying your real approval chain, your real trigger for sending a cease-and-desist letter and your real brand watch list makes the difference between "a legal AI tool" and "a tool that works the way you work."